**Q: I assumed `report_progress` in the MCP Python SDK takes a percentage from 0 to 100. My tool copies files and I don't know the total up front. What do I pass?**

It doesn't have to be a percentage. The argument to `await ctx.report_progress(...)`, where `ctx` is the tool's `Context` parameter, is a number that shows how much work is done so far. A file-copying tool can simply count: send 1 after the first file, 2 after the second, and so on.

```python
await ctx.report_progress(1)  # after the first file
await ctx.report_progress(2)  # after the second file
```

An integer or a decimal works. The condition is that the number goes up every time, so don't send the same value twice or a lower value than before.